**My Claude API tool calls sometimes have the wrong types, and once had a parameter I never defined. Same bug?**

*I've built several integrations, and I'd like to know whether one change covers both.*

The likely causes differ, but one fix overlaps. Wrong parameter types usually point to an ambiguous schema. A parameter that doesn't exist in your schema is likely model over-generation without strict mode.

For both symptoms, add `strict: true` to the tool to turn on strict mode. The condition is that your schema falls within the supported subset of JSON Schema.

The wrong-types problem has a second remedy: add `input_examples`, meaning sample inputs for the tool. For invented parameters, `strict: true` is the recommended fix, so check your schema against the supported subset before you enable it.